**What reached general availability on July 1, 2026**

July 1, 2026 was the date of Claude Code version 2.1.198, a release that also made subagents run in the background by default and added the `/dataviz` skill. Among those changes, one feature was announced as having become generally available. That feature was Claude in Chrome.